**Nothing has appeared for six minutes**

Lindiwe is watching live output from the research agent she built for her architecture studio. The terminal has been still for six minutes, and she wonders whether to kill it.

The troubleshooting list in the launch-your-agent Claude Code skill gives two explanations for a Claude Managed Agents stream that looks hung. One is that curl's `-N` flag was left off the streaming command. The other is that the run is simply long: the skill says 8–10 minutes is normal.

Lindiwe can first check whether her curl command includes `-N`. If it does, six quiet minutes still fall short of a normal run's length. The skill's advice is to poll `.status` instead of relying on the stream. A status of `idle` also matters afterward, because the skill says to list output files only once the session has reached it.